**Q: I maintain Claude samples in five languages. For each SDK, what's the one call that runs the tool loop and hands back just the closing reply?**

The tool runner, a beta SDK helper that executes Claude's tool calls and sends the results back, can skip the intermediate messages and give you the final one directly. The call depends on the language:

| SDK | Call |
|---|---|
| Python | `runner.until_done()` |
| TypeScript | `await runner` |
| C# | `runner.RunUntilDoneAsync()` |
| Go | `runner.RunToCompletion(ctx)` |
| PHP | `$runner->runUntilDone()` |

TypeScript has no method name to remember, since you await the runner object itself. In C# you `await` the method call, and in Go you also receive an error value. If you later add Java or Ruby samples, they work differently: Java needs a loop that keeps the last message, and Ruby's `run_until_finished` returns all messages.